The availability endpoints of Zoom Scheduler number five in the Zoom plugin's granular OAuth scopes reference, and each has its own scope. Every scope below is also available with an `:admin` suffix, for example `scheduler:read:availability:admin`.

```
Get availability     scheduler:read:availability
Patch availability   scheduler:update:availability
Insert availability  scheduler:write:availability
Delete availability  scheduler:delete:availability
List availability    scheduler:read:list_availability
```